Once an MCP client has decided which authorization server to use, and before it reaches client registration, it needs that server's endpoints and supported capabilities. It obtains them with a GET request, working through the OAuth 2.0 and OpenID Connect discovery endpoints in priority order. What comes back is the authorization server metadata, and the 2026-07-28 Model Context Protocol specification for HTTP authorization refers to the process as authorization server metadata discovery.